**Our reviewers and linguists go back and forth a lot over individual strings, and keeping up with it eats my week. Does the Smartling plugin in the Claude marketplace help with that side of things?**

It covers that work in two ways. First, the Smartling MCP server lets users search, tag and review strings across their projects. Second, it handles the back-and-forth itself: string issues and quality questions between reviewers and linguists can be raised, tracked and resolved from the AI assistant. Triaging quality issues is one of the example tasks that the plugin's listing gives for localization managers, project managers and engineers who already work in Smartling.